Marisol runs a small bakery's website and wants a chat box where visitors can ask about ingredients, sometimes attaching a photo of a cake they'd like copied. Her nephew, who codes, wonders which part of the Claude API to call.

The beta Messages API fits. A message is created with `POST /v1/messages`: the request sends a structured list of input messages containing text, images or both, and the model generates the next message in the conversation. The same endpoint serves a one-off question and a longer back-and-forth.

Multi-turn conversations through it are stateless. Each request therefore supplies the earlier turns itself in `messages`:

```json
[
  {"role": "user", "content": "Do you make gluten-free cakes?"},
  {"role": "assistant", "content": "Which flavor are you after?"},
  {"role": "user", "content": "Lemon, for twelve people."}
]
```